A short, loggable explanation comes with every failed dynamic workflow run in Claude Managed Agents (beta). Because the server composes the sentence and puts no content from the run into it, you can write it to your logs safely. Find it at `result.error.message` on the `workflow_run.status_ended` event, next to `result.error.type`. Confirm that `result.type` equals `"error"` before reading either one, as no other kind of result includes `result.error`. Code that looks for `error` directly on the event finds nothing, because that top-level field doesn't exist.